**How can I tell when a streamed Claude message begins and ends?**

*My handler marks the reply as done at the first `content_block_stop`. A teammate says that's the wrong signal. I also want a hook for when the reply opens. Which events should I use?*

Your teammate is right. In a Claude API stream, `content_block_stop` only tells you that one content block, such as a piece of text or a tool call, has finished. The event that signals the whole message is complete is `message_stop`, and it fires a single time, at the end.

For the opening hook, use `message_start`. That event also fires exactly once, at the beginning of the stream, and it contains the message metadata. In the Python SDK, compare `event.type` against `"message_start"` and `"message_stop"` as you iterate over the stream.